**The 30-second handshake limit behind a parent proxy**

Thirty seconds is how long a destination host has to complete the TLS handshake inside an open tunnel when Anthropic Sandbox Runtime's proxy is chained to an upstream; a slower host costs the request a 502. A refusal from the upstream itself is passed on differently, with the upstream's status line quoted to the client in two places, the response's status line and the response body. Both behaviours belong to `srt-proxy` when it is started with the `--parent-proxy` flag.